Evaluation is the name of the Claude API usage tier where an organization may begin while its account history is being established. It can apply to new organizations and to those with limited usage history. Limits on the Evaluation tier sit below the standard tier limits, as part of how Anthropic prevents fraud and abuse. They are starting limits, and they rise automatically as the organization builds usage history.